**Reconstructing a subagent's transcript from a Claude Code stream**

Rebuilding what a subagent wrote and thought takes more than the default `stream-json` output of `claude -p`, which after a run's first message carries its `tool_use` and `tool_result` blocks. The text and thinking blocks join the stream once forwarding is turned on, either with the `--forward-subagent-text` flag or with the `CLAUDE_CODE_FORWARD_SUBAGENT_TEXT` environment variable. Claude Code v2.1.265 is the minimum for those blocks when the run is a forked skill that Claude launched via the Skill tool from the main conversation.